The managing partner of a 30-lawyer firm wants a first written set of rules for how staff use AI tools, and she expects to type one request and receive a finished document covering everything. The policy-starter skill, part of the ai-governance-legal plugin in Anthropic's claude-for-legal GitHub repository, begins with questions instead. She could start it like this:

```
/ai-governance-legal:policy-starter "we need an AI policy for our 30-lawyer firm"
```

The skill tells Claude to run a scope interview before any drafting. Claude shows the possible policy sections as a checklist, she picks the ones she wants, and Claude builds those. The instruction is explicit that Claude must not pre-decide the sections for her. The skill's stated reason is that "a policy that tries to cover everything covers nothing."